**`coworkSessionRetentionDays` in Claude Desktop**

`coworkSessionRetentionDays` is the earlier name of the Claude Desktop key `taskSessionRetentionDays`, one of the retention keys that delete idle chats and sessions. When raising retention to `3650` before a migration from a cloud provider to Claude Enterprise, a configuration that has the earlier name gets the value under that name. A configuration with both names gets `3650` in both. On a Claude apps gateway, use `coworkSessionRetentionDays`, and set the retention keys in the catch-all policy as well as in every other policy that sets any of them.